Lena builds lesson materials for an online school. Her script splits a topic into pieces and sends each piece to Claude with only a one-line instruction, so no request ever mentions what the overall lesson is about.

The orchestrator-workers recipe in the Claude Cookbook handles this differently. A planning LLM (the orchestrator) defines subtasks, and each worker LLM receives three things: the original task, its own subtask, and any extra context. Step 2 of the Python method `FlexibleOrchestrator.process()` builds that prompt like this:

```python
worker_input = self._format_prompt(
    self.worker_prompt,
    original_task=task,
    task_type=task_info["type"],
    task_description=task_info["description"],
    **context,
)
worker_response = llm_call(worker_input, model=self.model)
worker_content = extract_xml(worker_response, "response")
```

Here `task_info` is one parsed subtask. `llm_call` sends the filled prompt to Claude, and `extract_xml` keeps only the text inside the `<response>` tags. Passing the full assignment along with the specific instructions is a deliberate design decision that gives workers better context.